Before building a review dashboard for a coding assistant product, an engineer needs to decide which database columns will hold Anthropic's flagged cases. The Safety Cases API (beta, part of the Compliance API on Claude Platform) returns each Safety Case in this shape:

```json
{
  "type": "compliance_review_case",
  "id": "rvc_01Hq3Zt8KpWv5NcR2yLbXs7D",
  "organization_id": "abcdef01-2345-6789-abcd-ef0123456789",
  "status": { "type": "open" },
  "created_at": "2026-11-23T18:42:07.106255Z",
  "updated_at": "2026-11-23T18:42:07.106255Z",
  "workspace_id": "wrkspc_01AbCdEfGhJkLmNpQrStUvWx",
  "policy_categories": ["cyber"],
  "enforcement_action": null,
  "transcripts": [
    {
      "item_id": "msg_01XFDUDYJgAACzvnptvVoYEL",
      "user_profile_id": null
    }
  ]
}
```

`type` is `compliance_review_case`, and `id` identifies the Safety Case. Since `status` is an object, the dashboard reads `status.type`. `policy_categories` is an array, and `enforcement_action` can be `null`, so its column must allow an empty value. The `transcripts` array lists the flagged messages, each with an `item_id` and a `user_profile_id`. The object also names the organization and workspace and carries both a creation time and an update time.